A venue network that blocks WebSockets can keep an Agent Battle bot from connecting even when the event server is healthy, and that situation is escalated to the workshop facilitator. Before concluding this, Claude is told to search `/tmp/mc-bot.log` for lines marked `[relay]` and to confirm that `curl $EVENT_URL/api/config` works from the participant's machine. These steps are the `/cwc-setup` playbook's answer, in the anthropics/cwc-workshops repository, to the error `bot did not register with the relay`.